SEP-2085 (created 2025-12-05, Final) divides the power to amend the Model Context Protocol (MCP) governance structure between two roles. Only Lead Maintainers may propose an amendment. A proposed amendment takes effect only if a two-thirds (2/3) majority of all Core Maintainers approves it, and the fraction is measured against all Core Maintainers. A Lead Maintainer's proposal alone therefore changes nothing until that approval is given. The SEP is preserved as a historical record of the accepted design, and later changes are not reflected in it.